# Code review: Google Cloud token entries in an Agent Proxy secrets file

A pull request adds entries so that Claude Code's self-hosted Agent Proxy creates tokens as its own Google Cloud identity and adds them to sessions' requests for each entry's hosts:

```yaml
gcs-access:
  identity: gcp_access_token
  allowed_hosts: [storage.googleapis.com, psc.internal.example.com]
bq-access:
  identity: gcp_access_token
  allowed_hosts: [bigquery.googleapis.com]
gcp-id:
  identity: gcp_id_token
  allowed_hosts: [example.com, storage.googleapis.com]
```

Using `identity` in place of `material` is correct. Three things must change.

1. **Duplicate kind.** `gcs-access` and `bq-access` are both `gcp_access_token` entries, and a secrets file may contain just one entry of each kind. Merge them.
2. **Custom DNS name.** `psc.internal.example.com` points at a Private Service Connect endpoint under the team's own DNS name, which doesn't count as a Google API host. For a `gcp_access_token` entry the proxy refuses calls to anything other than Google's API hosts, so remove it.
3. **Google host on the ID token entry.** Take `storage.googleapis.com` out of `gcp-id`. Most of the proxy's blocks for dangerous cloud calls don't cover a `gcp_id_token` entry, so Google's API hosts stay off its list.

The corrected file:

```yaml
gcp-access:
  identity: gcp_access_token
  allowed_hosts: [storage.googleapis.com, bigquery.googleapis.com]
  scopes: [https://www.googleapis.com/auth/cloud-platform]
gcp-id:
  identity: gcp_id_token
  allowed_hosts: [example.com]
```

The author asked whether a narrower `scopes` list could make the token safe. That field limits the scopes a request may ask for, while the dependable limit on a token's abilities is the set of roles on the proxy's identity. Review those roles before merging, and restart the proxy once the file is deployed.